**What the Managed Agents session tool runner leaves to you**

The session tool runner (`client.beta.sessions.events.tool_runner` in the Python SDK) executes allowed custom tool calls for a Claude Managed Agents session. It sends no tool confirmations and doesn't show the agent's messages, so it runs next to an event loop that you write with the async client. Your loop sends the `user.message`. It also has to reconnect until the turn is over, because its return is what stops the runner.